# Worked Example: Reading a PHP Claude API Call for Its Open Decisions

This program uses the Anthropic PHP SDK, installed with `composer require "anthropic-ai/sdk" "guzzlehttp/guzzle:^7"`, to send one message through the Claude Messages API.

```php
<?php
require 'vendor/autoload.php';

use Anthropic\Client;
use Anthropic\Messages\Model;
use Anthropic\Messages\TextBlock;

$client = new Client();

$message = $client->messages->create(
    model: Model::CLAUDE_OPUS_5_6,
    maxTokens: 1000,
    messages: [
        ['role' => 'user', 'content' => 'Suggest a name for a garden shop.'],
    ],
);

foreach ($message->content as $block) {
    if ($block instanceof TextBlock) {
        echo $block->text . PHP_EOL;
    }
}
```

Three parts of the program each stand for a choice that a larger project revisits.

**`new Client()` reflects a choice of language.** PHP is one option among several. A team that works in Python, TypeScript or C# has a Claude Platform client SDK for its language as well, and other client libraries exist beyond those three.

**`model:` reflects a choice of model.** The constant `Model::CLAUDE_OPUS_5_6` is the one that the Claude Platform quickstart uses for PHP. Claude models are not interchangeable: they vary in capability and in cost. The Models overview sets them side by side on both measures, which makes it the page to consult before keeping or replacing this constant.

**`messages:` reflects a choice of conversation shape.** The array holds a single `user` entry, so the program asks once and exits. It uses none of three core Messages API patterns: multi-turn conversations, which carry a dialogue over several messages; system prompts, which hold developer instructions; and stop reasons, which report why a response ended. A version in which the shop owner asks for alternatives would begin with the multi-turn pattern.